**Commit message: clear old tool results in the research agent (Go)**

*Summary:* add the beta tool-result clearing edit to the agent's Claude Opus 5.6 requests.

The agent calls tools over many turns, so this change asks the Claude API to clear older tool results. It uses the beta context-editing types of the Anthropic Go SDK.

```go
params := anthropic.BetaMessageNewParams{
    Model:     "claude-opus-5-6",
    MaxTokens: 16000,
    Betas:     []anthropic.AnthropicBeta{anthropic.AnthropicBetaContextManagement2025_06_27},
    ContextManagement: anthropic.BetaContextManagementConfigParam{
        Edits: []anthropic.BetaContextManagementConfigEditUnionParam{
            {OfClearToolUses20250919: &anthropic.BetaClearToolUses20250919EditParam{
                Trigger:      anthropic.BetaClearToolUses20250919EditTriggerUnionParam{OfInputTokens: &anthropic.BetaInputTokensTriggerParam{Value: 30000}},
                Keep:         anthropic.BetaToolUsesKeepParam{Value: 3},
                ClearAtLeast: anthropic.BetaInputTokensClearAtLeastParam{Value: 5000},
            }},
        },
    },
    Messages: history,
}

resp, err := client.Beta.Messages.New(ctx, params)
if err != nil {
    log.Fatal(err)
}
params.Messages = append(params.Messages, resp.ToParam())
```

*For whoever reads this later:*

- **The uneven nesting is intentional.** `Trigger` is a union, a struct in which one `Of...` variant is set, and its `OfInputTokens` variant wants a pointer, hence the `&` before `BetaInputTokensTriggerParam`. `Keep` and `ClearAtLeast` are plain structs and are assigned directly, with no wrapper and no `&`. All three inner structs store their number in `Value`.
- **The numbers are placeholders.** Treat 30000, 3 and 5000 as example values to tune.
- **The beta is written as a constant.** `Betas` is a `[]anthropic.AnthropicBeta`, so the literal `"context-management-2025-06-27"` would be accepted in place of `anthropic.AnthropicBetaContextManagement2025_06_27`.
- **History uses the beta message type.** `history` is a `[]anthropic.BetaMessageParam`. Each reply joins it through `resp.ToParam()`. Do not look for an assistant-message constructor called `NewBetaAssistantMessage`; the SDK offers no such function.